Organizations operating at scale on the Claude Platform can create and update issuers, service accounts and federation rules programmatically. They do this through Admin API endpoints that Anthropic described as new on June 17, 2026. Those endpoints make the federation configuration fully programmatic for Workload Identity Federation (WIF), the feature that swaps static API keys for short-lived, scoped credentials.